A pod running on k3s, kubeadm, OpenShift or an on-premise Kubernetes distribution can prove its identity to the Claude API with a token that its own cluster has signed. Kubernetes natively issues OIDC JSON Web Tokens to pods, with the API server as the issuer, and this holds across all distributions. These JWTs are called projected service account tokens. The Claude Platform feature that accepts them from self-managed clusters is Workload Identity Federation, abbreviated WIF.